**My understanding is that Claude for Education is meant for colleges and universities, while K-12 schools get something else. Correct?**

Yes, that's correct. Claude for Education is a version of Claude that Anthropic tailored for higher education institutions. The similar names can cause confusion, because Anthropic also has a product called Claude for Teachers, which is available to U.S. K-12 schools and districts. A university or college looking for the version of Claude built for its setting should look at Claude for Education, and a U.S. K-12 school or district should look at Claude for Teachers.